**How plan-zoom-product finishes its workflow**

`plan-zoom-product`, a skill in the partner-built Zoom plugin for Claude, closes its six-step workflow with three instructions that follow the classification of the user's problem. Claude is to recommend the primary Zoom surface (the product or interface to build on) and list the minimum supporting pieces. Next, it is to explain why the rejected alternatives are worse for this case. The final step is to end with a concrete next-step plan.